The host's IP address stands in for its hostname in one case of Git setup for self-hosted Claude Managed Agents: the name resolves to a private address, and someone other than you controls its DNS records. Put the IP address in `git.allowed_hostnames`, and use it in repository URLs too. Don't add the name to `git.private_hostnames` in this situation, because that setting is for hostnames whose DNS records you control.